When an agent's session on Claude Platform goes idle, the app may need to know whether a safety classifier cut the turn short by declining a request. The idle event carries the answer in two places: `stop_reason` and `stop_details`. If the type on either one is `refusal`, the turn should be treated as refused. A finished turn plus an idle session is how a refusal shows up in Managed Agents.